**Where does Claude Code's `minimumVersion` go, and what format does it take? I'd like to set it company-wide.**

`minimumVersion`, the key that stops auto-updates and `claude update` from installing anything older than a chosen release, is accepted in all four settings locations: user (`~/.claude/settings.json`), project (`.claude/settings.json`), local (`.claude/settings.local.json`) and the managed settings your organization deploys.

Write the value as a string, for example `"2.1.323"`. There is no default, so the key is unset until someone adds it, and Claude Code ignores a value that isn't a valid version. For a company-wide floor, put it in managed settings. The minimum you pin there can't be overridden by user or project settings.